**Who the `commercial-legal` plugin is for**

`commercial-legal`, a plugin in Anthropic's claude-for-legal repository, is for people who review, negotiate and manage commercial contracts: vendor agreements, SaaS MSAs (master services agreements), NDAs and renewals. Its cold-start-interview skill opens with a short preamble that says so, refers users from other practice areas to the command below, and asks them to choose quick or full setup. Claude is to wait for that choice before showing anything else.

```
/legal-builder-hub:related-skills-surfacer
```